Agent-loop efficiency on the Claude API includes four levers for slow tools that add time between model calls. Run independent read-only tool calls concurrently, start them as they finish streaming, cache repeated calls, and add timeouts. Async tools cover a further case, a custom tool that takes minutes. Tools that have side effects or must run in a set order call for caution or for skipping these changes, and near-instant tools are a reason to skip them too.